**Is the `/research` command in the claude-agent-sdk-demos research agent just a one-line prompt that passes the topic along?**

No. The prompt opens with a single line, "Research the following topic thoroughly: $ARGUMENTS", where `$ARGUMENTS` is the placeholder for the topic, but a five-step research strategy follows it. The steps are, in order:

1. Break Down the Topic
2. Parallel Research
3. Source Quality
4. Output Requirements
5. Synthesis

A set of Quality Standards comes after the five steps. Together they cover how to divide the topic, how researcher subagents search, which sources to prefer, where findings are saved and how the final report is produced. All of this is written in `research-agent/.claude/commands/research.md` in Anthropic's repository.